**The network admin will not forward a port**

A television studio keeps its equipment-booking tools on an MCP server inside the building's private network. A developer wants Claude to reserve cameras through those tools and asks for an inbound port so the server can be reached from outside. The network administrator's setup allows outgoing connections only, and the request is turned down.

MCP tunnels on Claude Platform remove the need for that port. They connect Claude to MCP servers inside your private network over an outbound-only connection, with no inbound ports open. Outbound-only means that the connection is opened from inside the studio's network toward the outside.

The booking server stays where it is, the network keeps its outgoing-only setup, and Claude reaches the server through the tunnel. The developer can withdraw the port request and set up an MCP tunnel instead.